A chemist left a coatings manufacturer for a competitor, which soon launched a suspiciously similar formula. The manufacturer's counsel wants to know what proof to gather. The claim-chart skill's element templates in Anthropic's claude-for-legal repository cover trade secret misappropriation (DTSA / UTSA), with a baseline drawn from 18 U.S.C. § 1836 and UTSA § 1.

Three elements apply. The information qualifies as a trade secret, meaning it is not generally known and derives economic value from not being generally known. The owner took reasonable measures to maintain secrecy. Misappropriation occurred, either through acquisition by improper means or through disclosure or use in breach of a duty to maintain secrecy. Counsel therefore collects evidence about the formula's value, about how the company guarded it, and about what the chemist owed and did. The jurisdiction's statute or pattern instruction controls and is confirmed before mapping.